To save money, the developer of a codebase question-answering bot trims a 200,000-token repository snapshot by hand before each question. Answers suffer whenever the trimmed part mattered.

Prompt caching offers another route: pay once to write the repeated content to a cache, then pay a lower rate each time it is read. On Claude Mythos 5.1, which is limited to verified organizations, the rates per million tokens (MTok) are $12.50 for a 5-minute cache write, $20 for a 1-hour cache write, and $0.25 for a cache read.

For the full snapshot, that means $2.50 or $4.00 to write and $0.05 per read, against $2.00 as ordinary input at $10 / MTok. The read rate is 2.5% of this model's base input price. Cache read prices differ by model, so that percentage is not universal.